`srt-proxy`, the standalone HTTP proxy from Anthropic's Sandbox Runtime, TLS-terminates the tunnels that clients open with CONNECT and allows no more than 256 of them at once. Beyond that number it answers 503 before sending the 200 that would accept the CONNECT. Each tunnel also has 10 seconds, counted from the CONNECT, to complete its TLS handshake. A tunnel that misses this deadline is closed and its slot is freed.